**Q: I'm new to this. When I read models through the Anthropic Terraform provider, what information do I get about each one?**

The provider's `anthropic_models` data source returns a list called `items`, and every entry in it carries ten read-only attributes. For identity there are `id`, the unique model identifier, `display_name`, a human-readable name, and `line`, the model line it belongs to. For dates there are `created_at` (release), `deprecated_at` (most recent deprecation) and `retires_at` (currently scheduled retirement). The `model_lifecycle` attribute holds the current stage, which is `active`, `deprecated` or `retired`. Two numbers describe token limits, `max_input_tokens` and `max_tokens`. Finally, `capabilities` is an object that maps capability names to their support details. The provider is in public beta, so breaking changes are possible.